**Q: Everything works for about a minute and then Zoom RTMS closes my connection. Why a minute?**

That timing matches an unanswered heartbeat. The RTMS troubleshooting guide in the partner-built Zoom Plugin for Claude attributes a connection that closes after about 60 seconds to a client that isn't responding to heartbeat messages, which arrive with `msg_type` 12. Reply to each with `msg_type: 13` and the same `timestamp`:

```javascript
ws.on('message', (data) => {
  const msg = JSON.parse(data);
  
  if (msg.msg_type === 12) {
    ws.send(JSON.stringify({
      msg_type: 13,
      timestamp: msg.timestamp
    }));
  }
});
```

The timeouts differ slightly by connection: about 60 seconds for the signaling connection and about 65 seconds for the media connection.